Version v0.1.0 of the command-development skill, part of Anthropic's plugin-dev toolkit for Claude Code, is dated 2025-01-15 and was the initial release. It contained basic command fundamentals, a frontmatter field reference and 10 simple command examples. The version history entry described it as "Ready for plugin-specific pattern additions".